Ruth teaches a programming course and wants a realistic test fixture: one full message showing how a Model Context Protocol (MCP) server tells a client which templates it offers. This is a successful `prompts/list` response under MCP specification 2026-07-28:

```json
{
  "jsonrpc": "2.0",
  "id": "list-prompts-example",
  "result": {
    "resultType": "complete",
    "prompts": [
      {
        "name": "code_review",
        "title": "Request Code Review",
        "description": "Asks the LLM to analyze code quality and suggest improvements",
        "arguments": [
          {
            "name": "code",
            "description": "The code to review",
            "required": true
          }
        ],
        "icons": [
          {
            "src": "https://example.com/review-icon.svg",
            "mimeType": "image/svg+xml",
            "sizes": ["any"]
          }
        ]
      }
    ],
    "nextCursor": "next-page-cursor",
    "ttlMs": 600000,
    "cacheScope": "public"
  }
}
```

It lists one prompt, `code_review`, with a required `code` argument and an SVG icon. Ruth's students can also read the surrounding fields: `nextCursor` signals that more results may be available, `ttlMs` says the client should consider the result fresh for 600000 milliseconds, and `cacheScope: "public"` declares that the response holds no user-specific data and may be cached across authorization contexts.